The error handler in a help-desk triage tool watches for one code to detect that a customer has stopped paying for its Claude usage. Some disconnected customers slip past it and are logged as generic authentication failures.

Linked billing, the beta Claude Platform feature that bills requests to a customer's Claude organization, can produce two errors here. After a connection ends, if the app still exists and no new connection replaces it, requests billed to that customer are typically refused within about 10 seconds with `user_profile_billing_not_authorized`. A request that carries the ended connection's access token can get a `401 authentication_error` instead, so the handler should account for both.

To confirm, the developer opens the User profiles page, where the customer's profile reads **Unlinked**. Recovery needs no new profile, because the customer can be linked again with the same one.